**Skipping the login shell, bypassing the proxy, pasting images**

To keep Claude Code's BashTool from using a login shell, set `CLAUDE_BASH_NO_LOGIN` to 1 or true; this variable came with version 1.0.124. To reach particular hostnames and IPs without going through the proxy, list them in `NO_PROXY`. To paste a clipboard image on Windows, press alt + v. The proxy variable and the Windows shortcut were both introduced in Claude Code 1.0.93.